**Self-test: async tools in Rust, C# and Go**

Background: with async tools on the Claude Messages API, an application answers a slow call right away with a `tool_result` of `status` `"running"`, and it declares a wait tool that the application itself answers once results are ready.

**1. A Rust agent wants to add a `status` to a block made by `error_result()`. What is wrong?**
That helper sets `is_error`, and no `tool_result` block can have `is_error` together with `status`. Start from `result` instead: `call.result("...").status(ToolResultBlockParamStatus::Running)`.

**2. Does the restriction apply only to Rust?**
No. It is a rule about the block itself. In any SDK, when a helper sets `is_error` for you, assemble the `tool_result` without that helper.

**3. Write a client with 10 retries in each language.**

- Rust: `anthropic::ClientBuilder::from_env().max_retries(10).build()?`
- C#: `AnthropicClient client = new() { MaxRetries = 10 };`
- Go: `anthropic.NewClient(option.WithMaxRetries(10))`

**4. Declare the wait tool with a 600-second maximum wait.**
Rust chains `.add_tool(WaitTool20261101::new().max_wait_seconds(600))`. C# adds `new WaitTool20261101 { MaxWaitSeconds = 600 }` to a `List<ToolUnion>`. Go places `{OfWaitTool20261101: &anthropic.WaitTool20261101Param{MaxWaitSeconds: anthropic.Int(600)}}` in its tools.

**5. The running status has similar names in all three SDKs. How do they differ?**
The separator changes. Rust writes `ToolResultBlockParamStatus::Running` with two colons. C# writes `Status = ToolResultBlockParamStatus.Running` with a dot, on a `ToolResultBlockParam`. Go joins everything into one identifier, `Status: anthropic.ToolResultBlockParamStatusRunning`, on an `anthropic.ToolResultBlockParam`.